When codegen adds a field to `message_delta`, a contributor to the Claude SDKs handles it in both the stable and the beta code and afterwards updates the tripwire test. The procedure exists because the fields are copied by hand and an overlooked one disappears quietly. The code doing that copying is the stream accumulators, and the instruction is found in the CLAUDE.md file of the anthropic-sdk-typescript repository.